An IT administrator at an architecture firm keeps a spreadsheet of what has been attached to each of the firm's Claude projects. He fills it in by asking project owners to send him lists, and the lists are usually out of date.

The Claude Compliance API can produce the list directly. Its List project attachments endpoint, `GET /v1/compliance/apps/projects/{project_id}/attachments`, returns the files and the project documents attached to the project named by `project_id`, including their IDs. One call covers both kinds of attachment, so he can script the spreadsheet instead of collecting it by hand:

```bash
curl https://api.anthropic.com/v1/compliance/apps/projects/$PROJECT_ID/attachments \
    -H 'anthropic-version: 2026-10-21' \
    -H "Authorization: Bearer $ANTHROPIC_COMPLIANCE_API_KEY"
```

The attachments arrive in the response's `data` array.